`request completed` is the proxy log entry that shows a pass in the test step of a no-gap change to a Claude Enterprise MCP tunnel, provided its status is `200` or `202`. It has to appear in the log of the second Docker Compose project, whose name is in `NEW`:

```bash
docker compose -p "${NEW:?}" logs mcp-proxy
```

Make tool calls from Claude and keep making them until the entry shows up there. There is a second requirement: none of the calls may fail. Only then do you proceed to stop the first project.